Samir follows a coworker's setup notes for the Code tab in Claude Desktop, but his new session looks different: the prompt box sits in the middle of the window. He needs to pick a project and run it on the WSL distribution on his Windows PC.

With a centered prompt box, two menus under the box handle this. The first control is the folder menu, which lists recent folders and an **Open a folder** option. It also has a **Repositories** submenu for cloud sessions and an **Environments** submenu for saved environments. The second control is the **Runs on** menu, which offers **Local** or **Cloud**. SSH connections and WSL distributions are in its **Other machines** submenu, so that is where Samir finds his distribution.